Reviewing a pull request at a pet-sitting app, a senior developer sees that a teammate shortened two alerts on Claude security sign-offs by deleting the line about who made the change. The teammate calls the line redundant, since only people make such decisions.

The line matters in Claude Platform's Security posture activities. An automatic change, such as an attestation that ended (`lapsed`), keeps the attestation's `status`. The Compliance API Activity Feed can therefore hold an activity with `status == "accepted_risk"` that is not an acceptance at all. Without the actor condition, the rule matches it too. The reviewer restores the sample form:

```sql
type == "org_security_control_attestation_updated"
AND status == "accepted_risk"
AND actor.type != "system_actor"
```

The rule for controls attested as Failed, on `status == "control_failed"`, needs `actor.type != "system_actor"` for the same reason.